**Confirming that Claude Code's fix for a review finding worked**

To see whether a reported problem was actually resolved, make the proof part of the request: tell Claude Code what to correct, then have it run the tests and display their output. This habit is worth applying to every fix you request after a review. A repair can also expand until it amounts to a sizable change in its own right. At that point it needs a fresh clean-context review, which means another run of `/code-review`.